Tunnel tokens in Claude Enterprise, both connect tokens and setup tokens, are scoped to a single MCP tunnel each. A connect token lets a tunnel client connect and receive requests, and a setup token lets the setup component add, view, and revoke certificate authorities (CAs). Neither can be reused on a second tunnel. An Owner or Primary Owner creates them in claude.ai and chooses how long they last.